While reviewing a colleague's streaming code for a warehouse-planning bot, Henrik notices that it assumes every block is either readable reasoning or the answer. He wonders whether another kind needs its own branch.

It does. With extended thinking on the Claude API, `redacted_thinking` is a block type separate from `thinking`. The Claude Cookbook's streaming handler for Claude Sonnet 5.5, written with the Anthropic Python SDK, records each block's type when the block starts. When a `redacted_thinking` block stops, the handler prints a notice and no reasoning text:

```python
current_block_type = None
for event in stream:  # stream from client.messages.stream(...)
    if event.type == "content_block_start":
        current_block_type = event.content_block.type
    elif event.type == "content_block_stop":
        if current_block_type == "thinking":
            print("\n[Completed thinking block]")
        elif current_block_type == "redacted_thinking":
            print("\n[Redacted thinking block]")
```

Henrik asks for that second branch, so that the bot labels such a block with a placeholder line.